**Self-test: five exercises on the Claude API bash tool**

The exercises concern `bash_20250124`, where Claude requests shell commands in `tool_use` blocks and the application runs them and returns `tool_result` blocks.

**1. The session already runs in a container. Name the controls still to be added.**
There are four: validating commands against an allowlist before they run (a blocklist is the weaker choice), limiting the shell process's resources, logging each command with its output, and redacting secrets from output.

**2. Which resources need caps, and what can set them?**
CPU, memory and disk. `ulimit` is an example of a suitable mechanism.

**3. A command prints a configuration file containing a password. What happens next?**
The application removes the credential, and any other secret, from the text before placing it in the `tool_result`.

**4. These commands run in order in one persistent session. In which directory does the last one execute?**

```python
commands = [
    "cd /tmp",
    "echo 'Hello' > test.txt",
    "cat test.txt",
]
```

It executes in `/tmp`. A persistent session carries the working directory forward, and environment variables too.

**5. Write the reply for a requested program that doesn't exist.**

```json
{
  "role": "user",
  "content": [
    {
      "type": "tool_result",
      "tool_use_id": "toolu_01A09q90qw90lq917835lq9",
      "content": "bash: nonexistentcommand: command not found",
      "is_error": true
    }
  ]
}
```

The shell's message is the `content`, and the `is_error` flag identifies the call as a failure.